A working tree at `/workspace` that persists across the messages of one session, inside a Docker container that is fresh for each session, is the environment Claude is told it has in the claude-quickstarts Docker self-hosted sandbox demo. Claude is also told that bash, ripgrep, git, curl and jq are in that container and that its role is a demo assistant running in a self-hosted sandbox. These statements make up the system prompt of the agent named "Self-hosted sandbox demo", defined in `agents/sandbox-demo.md`.